**Q: When I pull the conversation from a local session through the Claude Compliance API, the earliest messages come first unless I change something, right?**

Yes. The endpoint "Retrieve local session messages" reads the transcript of one local session, and its default order is oldest-first:

```http
GET /v1/compliance/apps/sessions/local/{local_session_id}/messages
```

Replace `{local_session_id}` with the ID of the session that you want to read. A default request gives you the transcript starting from its oldest messages. The `/messages` suffix is the part that selects the transcript. The same path without it, `GET /v1/compliance/apps/sessions/local/{local_session_id}`, retrieves the local session itself.